Cost reductions in investment banking materials are written as "implement cost optimization" or "drive operational efficiencies", not "cut costs". Higher profit is written as "enhance profitability" or "drive margin expansion", not "make more money", and the casual "help with" gives way to "support" or "facilitate". These substitutions are listed in the IB Terminology Reference of the ib-check-deck skill, within the pitch-agent plugin of Anthropic's anthropics/financial-services repository.